A new contributor to Anthropic's Rust client library has agreed on a coding rule with her reviewers and wants to write it down where both people and AI assistants will read it. She also spots a sentence elsewhere in the guidance file that she would like to reword.

The file is CLAUDE.md in the GitHub repository anthropics/anthropic-sdk-rust, home of the library for the Claude API that programs import as `anthropic`. Only one part of it is meant for hand edits: the part headed "This repository's own rules", which holds the rules about hand-written code. Her new rule goes there. A generator writes the rest of the file, so the rewording she has in mind is not an edit to CLAUDE.md at all. As the file puts it, "a change anywhere else in the file belongs in the generator."